A customer support lead keeps a text file of prompts that work well. Each afternoon he opens it, copies the paragraph that tells Claude how to summarize the ticket queue on screen, and pastes it beside the page.

In Claude in Chrome, the browser extension, reusable instructions belong in a skill. He saves the paragraph as a skill, then types "/" in the side panel to run it. When the side panel runs as a Claude Cowork session, a skill saved there can also be run from any surface.

He may come across mentions of shortcuts, which are the older way to reuse instructions. Shortcuts work only in the classic side panel on Team and Enterprise plans, and they no longer run on Pro and Max plans.